**Q: Why do all the Bedrock examples have `anthropic.` stuck on the front of the model string? Is that a typo or something I need to keep?**

Keep it. That piece is the provider prefix, and model IDs in Claude in Amazon Bedrock (the Messages API on the `bedrock-mantle` endpoint) carry it. Claude Opus 5.5 is `anthropic.claude-opus-5-5`, Claude Sonnet 5 is `anthropic.claude-sonnet-5`, and Claude Haiku 4.5 is `anthropic.claude-haiku-4-5`. The full prefixed string goes in the `model` field of the request body:

```json
{
  "model": "anthropic.claude-opus-5-5",
  "max_tokens": 1024,
  "messages": [
    {"role": "user", "content": "Hello, Claude"}
  ]
}
```

The body itself has the same shape as a Claude API request.